**Q: My Claude Design prototype has a plan comparison page with prices I never gave it. I thought it would always stop and ask if it was missing something?**

It doesn't always ask. In Claude Design, Claude may not have every fact, and your real pricing is a typical example. When something is missing, it may ask you, or it may make an assumption and continue. Prices that you never supplied may be such an assumption, so compare them with your real ones.

Always review Claude's work and check the details before you share a design. If a price is wrong, double-click the text on the artboard to retype it, or give Claude the correct figures in the conversation. Other people can't open the design until you share it.